**When users phrase requests loosely but expect results**

End users don't always write direct commands, and Claude 4.6 and later models or Claude Haiku 4.5 may answer a request for suggestions with suggestions alone. A developer can shift that default in the system prompt, so Claude proceeds with the likely action and uses tools to find what's missing:

```text
<default_to_action>
By default, implement changes rather than only suggesting them. If the user's intent is
unclear, infer the most useful likely action and proceed, using tools to discover any
missing details instead of guessing. Try to infer the user's intent about whether a tool
call (e.g., file edit or read) is intended or not, and act accordingly.
</default_to_action>
```

This is Anthropic's sample prompt for proactive action, `<default_to_action>`.